**Dashboard spec: two panels for an internal Claude usage page**

Both panels read `GET /v1/organizations/analytics/usage` from the beta Usage and Cost Analytics API through the Python SDK, which adds the beta and version headers. The organization is a Claude Console organization, which matters because the API key dimension applies only there.

**Panel 1, busiest identities.** An actor is the identity a request is attributed to, such as a user, a service account, or an API key. The panel ranks actors by call count.

```python
import anthropic

client = anthropic.Anthropic()

callers = client.beta.organization.analytics.usage.list(
    starting_at="2026-09-01T00:00:00Z",
    ending_at="2026-10-01T00:00:00Z",
    group_by=["actor"],
    order_by="requests",
    limit=25,
)
for row in callers:
    print(row.group.actor, row.usage.requests)
```

Without `order_by`, the ranking would use `total_tokens`. The panel's sort menu may also offer `output_tokens` and `uncached_input_tokens`; the fifth value, `time`, suits charts.

**Panel 2, tier mix for one key.** Filtering to a workspace and a key, then grouping by tier, gives each service tier a single row that totals the week.

```python
tiers = client.beta.organization.analytics.usage.list(
    starting_at="2026-09-01T00:00:00Z",
    ending_at="2026-09-08T00:00:00Z",
    workspace_ids=["wrkspc_01JwQvzr7rXLA5AGx3HKfFUJ"],
    api_key_ids=["apikey_01Rj2N8SVvo6BePZj99NhmiT"],
    group_by=["service_tier"],
)
for row in tiers:
    print(row.group.service_tier, row.usage.total_tokens)
```

The ID pickers are filled from the List Workspaces and List API Keys endpoints. The same IDs can be looked up in the Claude Console.

**Date picker.** Selections stop at 31 days, the most that one request may span. If the end field is blank, the API uses the earlier of the current time and 31 days after `starting_at`. Any future panel grouped by claude.ai project or project tag needs its own picker rules, because that grouping has separate limits on range, time bucket, and `ending_at`.